**What happens to per-message effort when a combination moves to a different Claude model?**

It gets reset. During a measured latency search on the Claude API, each combination (a set of changes switched on together) runs on every configuration carried forward, where a configuration is one setting of model, effort and thinking. If the combination includes per-message effort, you don't copy the levels from the configuration it was first measured on. You set them again, using the effort levels that the configuration under test itself accepts. Look up those accepted levels for each model in the current effort parameter documentation before you build the runs, and report all the results in a single table.